**Q: My understanding is that the TRES Finance rollup preview number isn't every historical match, just what the rule would pick up the next time it runs. Correct?**

Correct. According to the tres-rollup-review skill in the TRES Finance plugin for Claude Code, the count from `subTransactionRollupRulePreview` is what the rule would actually roll up on its next run, not raw all-time matches. The engine passes the window through its own eligibility logic, which leaves out the current incomplete period and the unsynced/buffer tail. Sub-transactions that have already been rolled up are excluded too. For that reason the preview does not show what an existing rule has produced in the past, and the skill counts that with a separate query.